**Q: I'm new to this and want to try the full end-to-end evaluation in the Claude Cookbook RAG guide over lunch. Will it finish, and how will I know it's progressing?**

The recorded run of the guide (July 2, 2024) gives a rough benchmark. With Claude 3 Haiku generating answers, Claude 3.5 Sonnet judging them, and re-ranking switched on (Claude reordering the retrieved documents), it averaged about 6 to 7.5 seconds per question. That is roughly 10 minutes for 100 questions. Running accuracy was printed every 10 questions:

```
Processed 10/100 questions. Current Accuracy: 1.0000
```

Running the evaluations in full may hit rate limits, depending on your usage tier. Consider skipping the full end-to-end evaluation if you want to conserve tokens.